**Finaloop on the Claude marketplace**

Finaloop is a plugin for Claude that deals with a company's financial data. Its Claude marketplace listing is at claude.com/marketplace/plugins/plus-margins, an address that ends in "plus-margins" and does not contain the Finaloop name. The page carries an "Add to Claude" button.

The listing's tagline is "Your business financial brain," followed by the promise that a user can talk to every number in the business in real time. Two further claims fill out that description, one about breadth and one about accuracy.

The breadth claim concerns where the numbers come from. According to the listing, Finaloop connects 1,000+ sources. Five are named as companies: Shopify, Amazon, Stripe, Meta and Google. Three more are named as categories: banks, payroll and inventory. The stated purpose of joining these sources is to let a user run the business from a Claude conversation, working on what the listing calls accrual-grade accounting data. Accrual accounting records revenue when it is earned and expenses when they are incurred, which can differ from the dates on which cash moves.

The accuracy claim concerns the answers that come back. Finaloop's listing says that every answer is reconciled to the penny. Reconciliation, in accounting, means checking one set of records against another until the figures agree. The listing describes the result as "numbers you can defend in a board meeting."

The real-time access, the count of 1,000+ sources and the penny-level reconciliation are all statements that the Finaloop listing makes about the plugin.